A bar chart in a translation agency's admin tool ranks Claude roles by how many permission rows they have. The broadest role in the company shows up at the bottom with a count of one.

The Claude Enterprise Admin API does not expand blanket grants. When `GET /v1/organizations/rbac_roles/{rbac_role_id}/permissions` lists a custom role holding `capability_access_all` (every product feature) or `capability_access_all_ga` (every feature not labeled beta or research preview), the grant appears as a single `organization` row. Counting rows, or counting only the features that other rows name, understates what the role can reach.

The tally should detect either action and treat that row as covering everything its variant describes. It should not overcount either: a blanket row excludes model access, the `permission_`-prefixed admin-panel permissions, and `inference_hooks_inspection`, which requires its own named row.